**Is a single transcript enough, or does dreaming need a big batch?**

*Our agent has only run once so far, but it was a long, useful session.*

One is enough. A dream in Claude Managed Agents (a research-preview job that rebuilds an agent's memory store) takes anywhere from 1 to 100 sessions. You list their IDs in the `session_ids` array of the `sessions` input, even when there is only one. In Python, that entry looks like this:

```python
{"type": "sessions", "session_ids": [session_a]}
```

Claude treats these sessions as past transcripts to mine: it looks for patterns and insights in them and folds what it finds into the output memory store. The dream also needs a pre-existing memory store as its other input.